Keyword, agency, state, agency type and status are the five filters available for narrowing a search of US state and local government solicitations from inside Claude. The search reaches both open solicitations and past ones, and it takes in RFPs (requests for proposals), RFQs and bids. A seller could, for example, ask in plain language for solicitations from one state that match a keyword. This capability belongs to Civic IQ, listed in the Claude marketplace.